**I'm working through the Claude Academy course "Building with the Claude API" and sent the same long prompt twice. Shouldn't Claude have cached it on its own?**

Not as that course teaches it. According to "Building with the Claude API", work done on messages is not cached automatically. You have to manually add a cache breakpoint to a specific block in your request. A cache breakpoint is a `cache_control` field on the block, set to `{"type": "ephemeral"}`.

Once the breakpoint is there, Claude caches the processing work for everything up to and including that block. A follow-up request uses the cache only if that content is identical. Add the field to the block holding your long prompt and send the request again.